Regular expressions currently pull fields out of Claude's free-text replies in an appliance-repair helper, and a second script guesses which manual passage each answer came from. The developer wonders whether built-in features could replace both on Claude Models on Google Cloud (Google managed), the offering that Google runs within Agent Platform.

Both needs map to supported features: structured outputs for the fields and citations for the passages. Alongside tool use, the offering also supports the Messages API, thinking and prompt caching. Two more features come with conditions. Resumable Messages is in beta, and fast mode is available on supported models only.

These names are not the complete set. For any other feature, the developer should open that feature's documentation page, which shows whether Claude Models on Google Cloud (Google managed) supports it. The Features overview page lists every feature.